**`settings:search`, `settings:sortByTokens` and `settings:retry`**

These three Claude Code keybinding actions belong to the `Settings` context. `settings:search`, on the / key by default, enters search mode. `settings:sortByTokens`, on T, toggles sorting the `/skills` list by token count. `settings:retry`, on R, retries loading usage data after an error. To move one of them to another key, add a block with `"context": "Settings"` to the `bindings` array in `~/.claude/keybindings.json`; Claude Code applies the edit without a restart.